**Q: I'd like a panel showing how many Claude Code sessions are waiting for one of our self-hosted runners, plus a sensible alert. Which series should I use?**

If your Claude Code self-hosted environment (public beta on Team and Enterprise plans) runs the on-demand orchestrator, the process that starts runners as sessions queue, two of its Prometheus series cover backlog. Graph `claude_code_self_hosted_orchestrator_pool_pending_sessions` for queue depth; `pool` in that name refers to the environment. Then alert whenever the circuit-broken series is above zero:

```text
claude_code_self_hosted_orchestrator_queue_circuit_broken_sessions > 0
```

Both `orchestrator_*` series exist only on environments running the on-demand orchestrator. A fixed fleet won't have them, and the runners export no queue-depth series, so there you check the environment's **Activity** tab on the **Cloud environments** admin page.